AWS credentials authenticate the request when a telemetry destination is permanently removed on Claude Platform on AWS. Curl's `--aws-sigv4` option signs it, `--user` supplies the access key ID and secret access key, `x-amz-security-token` carries the session token, and `anthropic-workspace-id` carries the workspace ID:

```bash
curl https://aws-external-anthropic.$AWS_REGION.api.aws/v1/organizations/telemetry_destinations/$DESTINATION_ID \
    -X DELETE \
    -H 'anthropic-version: 2026-10-21' \
    --aws-sigv4 "aws:amz:$AWS_REGION:aws-external-anthropic" \
    --user "$AWS_ACCESS_KEY_ID:$AWS_SECRET_ACCESS_KEY" \
    -H "x-amz-security-token: $AWS_SESSION_TOKEN" \
    -H "anthropic-workspace-id: $ANTHROPIC_AWS_WORKSPACE_ID"
```

This is the AWS form of the beta Delete a Telemetry Destination call.